**Q: Is preserved-thinking enforcement an account-wide switch? I don't have a staging org to experiment in.**

No, the opt-in works one request at a time. Preserved thinking is the Claude API check, on models such as Claude Sonnet 5.5, that each replayed `thinking` block still matches the system prompt, tools and messages that preceded it. A request is opted in when it carries the enforcement field, set to `drop_block` (drop the reasoning after an edit) or `error` (fail the request). You can therefore replay a handful of saved conversations from a test script with the field set, and the rest of production traffic stays untouched. Keep the field in that script: copied into production code, it opts in every request that carries it, which should wait until your history-edit fixes have landed.